Streaming with structured outputs, the Claude API feature that constrains responses to a JSON schema, delivers output in larger pieces. During a long pause, pings on the stream can be 30 seconds apart. Any idle timeout, the limit on how long a client waits without receiving data, has to leave room for gaps of that length. A quiet interval of up to 30 seconds between pings is within what such a stream can do.